Two hundred restaurant menus were handed to an allergen-labeling agent at a food delivery app, and it worked through them without starting a parallel job. The developer is puzzled, since he enabled that capability on the agent. Its system prompt reads only "You label allergens in menus."

The missing piece is in the prompt. Enabling dynamic workflows on a Claude Managed Agents (beta) agent gives it the ability to start runs, in which a workflow it writes spreads work over many agents. It should also be prompted to use that ability, so whenever workflows are on, the system prompt should include a line saying when to start a run. In Python:

```python
agent = client.beta.agents.create(
    name="Allergen Labeler",
    model="claude-opus-5-6",
    system="You label allergens in menus. When you're given more than a few menus, start a workflow run that reads them in parallel and combines the labels. Handle one or two menus yourself, without a run.",
    multiagent={"type": "multiagent_20261001", "workflows": {"type": "enabled"}},
)
```